**Questions and answers: limits and thresholds in Claude Code 2.1.296 and 2.1.299**

*How long can a `/btw` side question wait?* In non-interactive sessions, version 2.1.299 returns a timeout error once the question has gone 11 minutes unanswered. That release also removed `git add .` from the `/ultrareview` upload errors, since the command could stage or commit untracked files like `.env`.

*How long does `claude plugin test` wait on a mod?* A mod is an extension with hooks and interface elements. Under 2.1.299, a call to a mod's served `$` method fails if ten seconds pass without an answer, matching a session. Test authors should also note that each mod's Box or Text root in `ui.render` trees carries `part: { plugin }`, which exact-tree assertions must include. The `turn.start` hook now fires for subagents and teammates too, and `e.agentId` is missing only on the main loop.

*Can the wait between overload retries be longer?* Yes. Version 2.1.296 added `CLAUDE_CODE_OVERLOADED_RETRY_MAX_DELAY_MS`, which sets a longer maximum backoff delay for overloaded (529) requests.

*Can the Read tool exceed its size limits?* Its `allow_large` option, added in 2.1.296, lets Claude read a text file past the usual limits in a single call when the whole file is needed and the context has room.

*When does Claude in Slack skip its intro message?* The 2.1.299 Claude Tag entries say it joins quietly when a channel has more than 100 members. They also let it delete a canvas it created in a channel when asked, and have it correct a wrong message by an in-place edit with a short "Edited" note, replacing the earlier strikethrough.